Requests quoted on an html-plan page can be tagged with the channel they came through: a prompt, Slack, GitHub, a doc, an email, a meeting or a transcript. The html-plan skill, from the anthropics/claude-plugins-community repository, lists the allowed values like this:

```
via="prompt|slack|github|doc|email|meeting|transcript"
```

Its blocks reference illustrates grouping several quotes in one element, opened with `<details class="thread"><summary>Why · 2 requests</summary>`. One value from the list is set on each quote through the `via` attribute of the `doc-quote` block.